**Q: Allium plugin's dex-analysis: Uniswap-style trades only, right?**

A: No, it is broader than that. In the Allium plugin for Claude, `dex-analysis` is a methodology playbook for analyzing DEX/AMM data on Allium, where DEX means decentralized exchange and AMM means automated market maker. It addresses three kinds of data: trade, liquidity and pricing. Uniswap is one of several names in its description, which also lists PancakeSwap, PumpSwap/Pump.fun, Orca and Pendle. The playbook extends to aggregators, with 0x and 1inch named, and to perp DEXs (decentralized exchanges for perpetuals) like Hyperliquid.